Migration from Claude Opus 5 to Claude Opus 5.6 leaves the size limits untouched: both models have a 1M-token context window and a 128K-token max output on the synchronous Messages API. Thinking is what changes. On the Claude API, the effort parameter defaults to `high` for Claude Opus 5 and to `medium` for Claude Opus 5.6. Adaptive thinking, in which the model decides how much to think, is always on in Claude Opus 5.6.